**Freeing context space in Claude Code sessions**

One way to keep room available in Claude's context window during Claude Code sessions is to review the tool servers you have connected. Tool names and server instructions load into every session for each connected MCP (Model Context Protocol) server, including any you have stopped using. You can see your servers with `claude mcp list`, then drop the unneeded ones by name with `claude mcp remove <name>`.